On her first day at an emergency management agency, a logistics coordinator tries to sign in to Claude and gets a page that reads **Almost there**. She calls the tenant administrator, who manages the agency's Claude for Government deployment.

The cause is routing. Routing rules determine which organization a person lands in, and someone new cannot sign in until a rule places them in one. The setup wizard covers this in its **Routing** step. No rule covers the coordinator yet.

To confirm, the administrator opens **Identity and access** in the web portal's tenant view and finds her attempt under **Rejected sign-ins**. Selecting **Test in preview** shows whether any rule matches her. After adding a rule that covers her, the administrator runs the preview again, sees the match, and asks her to sign in once more.